**Worked example: comparing the two cloud platforms for data residency**

A developer is evaluating Claude Platform on AWS and Claude Models on Google Cloud (Anthropic managed) for an application that sets `inference_geo`, the parameter that chooses where Claude inference runs. She works through three questions.

*Can she configure workspace geo?* Workspace geo controls where data is stored at rest and where endpoint processing happens. The answer is no on both platforms. On AWS, Claude Managed Agents sessions run with workspace geo `"us"`. The Google Cloud platform has a further limit: the workspace's inference geo settings are also not configurable there.

*Is her model covered?* She first considers Claude Sonnet 5.6. On AWS, data residency is available for Claude Sonnet 5.6, 5.5, 5 and 4.6, along with Claude Opus 5.6, 5.5, 5, 4.8, 4.7 and 4.6, Claude Fable 5.2, 5.1 and 5, and Claude Haiku 5.5, through both the Messages API and Managed Agents. The Google Cloud platform lists those models too, through the Messages API. Her second candidate, Claude Mythos 5.1, is listed on the Google Cloud platform, while AWS has no Mythos models on its data residency list.

*What data handling status applies?* Data residency is eligible for zero data retention and for HIPAA readiness, and the applicable endpoint is `/v1/messages` with `inference_geo`. For zero data retention, Covered Models are subject to restrictions.

For a Claude Sonnet 5.6 agent built on Managed Agents, AWS is the listed option of the two. For Claude Mythos 5.1 through the Messages API, Google Cloud is.